During a factory's morning stand-up call, a bot is supposed to present the production dashboard and take it down afterwards. Elif, who writes the plant's internal tools, also wants the bot to check whether it is already presenting.

The share helper in the Zoom Video SDK for Linux covers this. It is an `IZoomVideoSDKShareHelper`, returned by `getShareHelper()` on the SDK object. The Zoom plugin's Linux guide in anthropics/knowledge-work-plugins lists these calls:

```cpp
IZoomVideoSDKShareHelper* share = video_sdk_obj->getShareHelper();
share->startShare();
share->startSharingExternalSource(shareSource);
share->stopShare();
bool isSharing = share->isSharingOut();
```

The SDK can share screens or inject custom share content, and the helper has two start calls: `startShare()`, and `startSharingExternalSource(shareSource)`, which takes the external share object as its argument. `stopShare()` ends sharing. `isSharingOut()` returns a bool, which Elif can test before starting.